**Q: Where do urgent support tickets end up when the review-reputation skill in Anthropic's Small Business plugin reads Zoho Desk?**

Open Zoho Desk tickets with priority High belong in the Disputes and tickets count. The skill says they should not appear only in the theme list, so a high-priority ticket that is still open gets counted there even if its complaint also feeds a theme. Both conditions are named: the ticket is open, and its priority is High. The example Sources block in the review-reputation skill also calls such tickets out on the Zoho Desk line:

```
Zoho Desk tickets            12   — 2 open, priority High
```